`events.stream()` should be opened before `events.send()` is called when driving a Claude Managed Agents session. The stream delivers only the events emitted after it opens, so sending first can cause the start of the turn to be missed. The Chat SDK × Claude Managed Agents quickstart in anthropics/claude-quickstarts follows this order in `src/managed-agents.ts`:

```
events.stream()   // first: open the stream
events.send()     // second: send
```